An architect's review assistant sends Claude a lot at once: tool definitions, firm standards in the system prompt, a building-code document, floor-plan images and results from earlier tool calls. The developer planned to mark all seven stable pieces for reuse and wasn't sure non-text pieces could be marked at all.

They can. In Claude API prompt caching, a `cache_control` breakpoint goes on any content block: system text blocks, tool definitions, and message content blocks of type `text`, `image`, `tool_use`, `tool_result` or `document`. The limit is the count, at most 4 breakpoints per request.

Seven markers aren't needed, since a breakpoint caches the prefix up to it. One on the last system block covers tools and system together:

```json
"system": [
  {"type": "text", "text": "<firm standards>", "cache_control": {"type": "ephemeral"}}
]
```

The remaining three belong at stability boundaries in `messages`.